**Using a model id that the CLI has no local record of**

A model id missing from the CLI's local knowledge is no longer rejected as unrecognized for that reason in the TypeScript Claude Agent SDK. The API is asked to confirm the id, and the check happens on a session's first use of it. This behavior belongs to the `setModel()` method and was introduced in version 0.3.268.